With a meeting ten minutes away, a property manager has Claude's answer about the notice period in a lengthy lease. She wants to see the wording herself before repeating it to a tenant, and scrolling through the PDF page by page would use up the time she has left.

If she has added CiteLLM, a connector from the Claude marketplace, the check is a click. CiteLLM shows answers about a PDF in an interactive viewer, and clicking any answer jumps to the place in the document that it came from. Each answer is cited to a page and passage, and that passage is highlighted.

CiteLLM claims that this lets a user verify an answer in seconds rather than searching the document. The manager clicks the answer about the notice period, lands on the highlighted clause, and reads it.